**Create User Profile and List User Profiles (Claude API beta)**

Create User Profile is a Claude API beta endpoint that registers one of your end customers. Its response gives you an ID, which you then send on the requests that you make for that customer. List User Profiles uses the same path with GET and returns the user profiles in your organization, ordered newest first by default.

```
POST /v1/user_profiles
GET  /v1/user_profiles
```